A validated tool call can lack a field that its schema defines. For instance, `{"location": "San Francisco, CA"}` is a conforming input for the schema below even though it has no `unit`, because only `location` is required. A Python SDK caller reads that value from `response.content[x].input`. Optional properties like this one are allowed in strict tool use, the Claude API feature enabled by `strict: true`.

```python
input_schema = {
    "type": "object",
    "properties": {
        "location": {"type": "string"},
        "unit": {"type": "string", "enum": ["celsius", "fahrenheit"]},
    },
    "required": ["location"],
    "additionalProperties": False,
}
```